DirectBooker's Claude marketplace listing describes the hotel plugin as suited to trips planned on very different timelines. At one end, it gives the example of a last-minute airport room for tonight. At the other, it mentions a resort or wellness retreat booked weeks ahead. Across that range, the listing says, DirectBooker helps a traveler plan the trip.